Questions come before any price when a customer requests a car insurance quote in the sample dialogue of Anthropic's Python support chatbot for the Claude API. The assistant asks, in a four-item list, for the vehicle's make and model, its year of manufacture, the approximate miles driven and the primary driver's age. It closes with "Once you provide this information, I'll use our quoting tool to generate a personalized insurance quote for you." This exchange is `<example 5>`, the fifth sample in `EXAMPLES`.